Commits made through Claude Code carry a git trailer like `Co-Authored-By` by default, and pull request descriptions carry a plain-text attribution. To change either one, or the session link, use the `attribution` key in a user, project, local, or managed settings file. Give it an object in which `commit` is the string for commits, `pr` is the string for pull requests, and `sessionUrl` is a Boolean. Leaving the key out keeps the standard attribution.